In Sunset Boulevard, a theme from the theme-factory skill in Anthropic's anthropics/skills repository, Warm Sand and Deep Purple cover the roles beyond the two accent colors. Warm Sand, hex code `#e9c46a`, is used for highlighting and backgrounds. Deep Purple, hex code `#264653`, is used for dark contrast and text.